**Parameter formatting rules in the tool use system prompt**

The tool use system prompt, which the Claude API constructs for requests carrying `tools`, includes a passage about how the model should write parameter values:

```text
String and scalar parameters should be specified as is, while lists and objects should use JSON format. Note that spaces for string values are not stripped. The output is not expected to be valid XML and is parsed with regular expressions.
```

So plain values go in unchanged and keep their spaces, structured values are JSON, and parsing relies on regular expressions and does not demand valid XML.